**The `release-notes` example skill and its git inputs**

`release-notes` is an example custom skill in the skills reference of the claude-code-setup plugin (anthropics/claude-plugins-official) that generates release notes from commits since the last git tag. It gathers its material with dynamic context injection, in which a shell command's output is placed into the skill before Claude sees it. One command lists the commits and another reports the last tag:

```yaml
---
name: release-notes
description: Generate release notes from commits since last tag
disable-model-invocation: true
---

## Recent Changes
- Commits since last tag: !`git log $(git describe --tags --abbrev=0)..HEAD --oneline`
- Last tag: !`git describe --tags --abbrev=0`
```

With `disable-model-invocation: true`, the user is the one who invokes it.